`tool_result` blocks are the only content allowed in the user message that resumes a Claude API turn mixing server tools and client tools. The developer runs the client tools and returns one block per `tool_use` block in the response:

```json
{
  "role": "user",
  "content": [
    {
      "type": "tool_result",
      "tool_use_id": "toolu_01PjgRJLbXrXEMZwDNYLnBqk",
      "content": "Linux demo-host 6.8.0-52-generic x86_64 GNU/Linux"
    }
  ]
}
```

The `tools` array stays the same. If the waiting server tool is no longer defined, the request fails with a 400 whose message ends, for example, ``but no `web_fetch` tool was provided``.